The directory `legal-clinic/skills/client-intake/references/intake-templates/` in Anthropic's claude-for-legal GitHub repository holds the practice-area intake templates of the legal-clinic plugin, whose full name is Claude for Law School Clinics. These templates serve the plugin's `/client-intake` skill. The layout is one file for each practice area that the clinic handles, so every area of law the clinic works in gets its own template file inside that folder.